**What is a Safety Notice, and how do I answer one?**

*I just started with Anthropic's Safety Cases API and found "notices" too. Are they the same as cases?*

They're separate. A Safety Notice is a message Anthropic sends about one or several of your Safety Cases, or about your whole organization, and it may request an answer by a set time. In the beta Safety Cases API, part of the Compliance API, `kind.type` identifies the kind:

- `response_requested` asks you to respond; you answer it by responding to the Safety Case.
- `warning` is a warning.
- `question` is a question; you answer it by contacting your Anthropic account team.

Other kinds may be added, so accept unfamiliar values.